A failed or interrupted shell command still refreshes Claude Code's open changes pane, but a failed edit does not. `Bash` and `PowerShell` calls count unless they were refused, while `Edit`, `Write` and `NotebookEdit` calls count only if neither refused nor failed. The first such edit in the main loop pins the repository and requests that the pane open, given enough terminal room, checkpointing turned on, and a session other than a background one with `tui` set to `default`. The diff mod, the `/diff` plugin, does this through its `tool.call` hooks.